**Planned key rotation: what happens to checkpoints you already hold**

A planned key rotation changes the key that signs checkpoints (signed commitments to all entries so far) of the Access Transparency transparency log, which is in beta. Checkpoints already in your hands survive it. A saved one remains a valid starting point, since the append-only proof to a newer checkpoint does not depend on which key signed it. An archived one keeps verifying because earlier keys stay in the verifier key set. In `axt-verify`, Anthropic's verifier, use `--from-trusted` for an archive signed by a retired key.